A data engineer has connected Claude to a tool server inside her company's network, the calls are failing, and she doesn't know which container to look at first.

Her setup came from `/create-docker-mcp-tunnel`, a command in the mcp-tunnels plugin (anthropics/claude-plugins-official) that builds an Anthropic MCP tunnel with Docker Compose. The command names two primary diagnostics:

```bash
docker compose logs cloudflared
docker compose logs mcp-proxy
```

The first covers cloudflared, the agent that holds the outbound-only connection to the Anthropic tunnel edge, so its log shows token and edge-reachability problems. The second covers mcp-proxy, Anthropic's proxy, whose log shows config, certificate and routing problems.

The command's recommended order is the outbound connection first, then the inner TLS handshake that the proxy terminates, and then routing to the upstream MCP server.